# Design note: the identity provider side of gateway single sign-on for Claude Desktop on 3P

Single sign-on between Claude Desktop on third-party (3P) and an LLM gateway depends on choices made at the identity provider and at the gateway. Three of them account for distinct failures.

**Client type.** Claude Desktop is a public PKCE (Proof Key for Code Exchange) client, and it sends no client secret. A confidential (Web) client registration expects one. That mismatch is the usual reason for `Token exchange failed (HTTP 401)`, and for a browser that shows "Connected" while the app says the sign-in failed. Register a public/native client:

| Identity provider | Choice |
|---|---|
| Okta | **Native Application** |
| Entra ID | **Mobile and desktop applications** platform |

Make this choice at creation time. An application's type generally can't be changed afterward, so correcting a Web registration may require a new application.

**Issuer.** The `issuer` value has to be the issuer base URL, such as `https://YOUR_ORG.okta.com` for Okta. The metadata URI, which ends in `/.well-known/openid-configuration`, is a common wrong entry. It doubles the path and leads to `OIDC discovery failed (HTTP 404)` or `(HTTP 405)`. Removing the suffix corrects it.

**Token validation.** A completed sign-in doesn't mean the gateway will accept requests. If it refuses them, compare the audience, issuer and keys that the gateway validates with the token that it receives. On LiteLLM there is one more condition: a user with no LiteLLM user record is rejected.